# Sample Pull Request Description: Bump the `anthropic` Python SDK From 0.x to 1.x

**Outcome.** The service now runs on `anthropic` 1.x. One decision and one local cleanup command remain open.

**New package in the lockfile.** `httpx2` will show up in the diff, and a supply-chain scanner may report it as a possible typosquat of `httpx`. It is the HTTP library that the SDK itself requires on 1.x. Provenance: maintained fork of `httpx` by the original author, published by Pydantic, repository `github.com/pydantic/httpx2`, version line 2.x.

**Package removed.** `httpx-aiohttp` is dropped with this upgrade. Existing virtual environments can clear it with:

```bash
pip uninstall httpx-aiohttp
```

**Call sites rewritten because 1.x breaks them.**

- Streaming through `parse(stream=)` now goes through `messages.stream()`.
- The `compaction_control` argument is gone, and server-side compaction replaces it.
- A request that passed bytes in `body=` now passes them in `content=`.
- An `isinstance` check against `Stream` was retargeted.
- The legacy module that called `completions.create` with `HUMAN_PROMPT` and `AI_PROMPT` was ported to the Messages API, because none of those three works on 1.x.

**Decision for the owner.** Porting the completions calls required picking a model for them. Please confirm the model in that module or name another before merging.

**Verification.** `python -m compileall -q` passes on the changed directories, and the type checker, which flags nearly every missed call site once 1.x is installed, reports no errors. The test suite was not run, since it needs credentials.